After an acquisition, a mining company's geology assistant may have to change clouds. It runs on Claude Opus 5.5, and it keeps chatting while ore-body models compute for minutes. The lead developer asks which destinations would preserve that behaviour.

The assistant relies on async tools on the Messages API, where a `tool_result` with `status: "running"` holds a slow call open until its outcome is sent. The feature is stable on:

- Claude API
- Amazon Bedrock
- Amazon Bedrock (bedrock-runtime)
- Claude Platform on AWS
- Claude Models on Google Cloud, both Anthropic managed and Google managed
- Microsoft Foundry

One entry has limits. Amazon Bedrock (bedrock-runtime) supports async tools through InvokeModel only, so code written against Converse won't get them, and they aren't available there in AWS GovCloud. Model choice also varies by platform, so any model change needs its own check.